**How many themes does the Claude app have?**

*A coworker told me Claude only has an on/off toggle for dark mode. I was hoping for a few more color schemes. Is it really just the one switch?*

Your coworker is slightly off. The Claude app has a setting named Theme, and it is a choice among three values: System, Light, and Dark. Those three are the whole list for Theme. You pick one by logging in, clicking your initials or name in the lower left corner, and opening Settings > Appearance. Anyone who still has the older Settings layout finds Theme under Settings > General instead.